**Handing a workspace's guest policy back to the Slack defaults**

A workspace stores its own guest policy, and an admin wants it to inherit from the organization's Slack defaults again. Leaving the field out of an update won't do that, because an omitted setting keeps its value. An explicit `null` will:

```json
{"settings": {"guest_policy": null}}
```

Instructions can also be cleared by sending them blank, whereas the reply mode and a restricted pool have separate rules for `null`. All of this concerns the `settings` object of the Claude Tag API, an Enterprise-only beta.